**How to handle a vendor statement with the ap-processor skill**

The ap-processor skill in Anthropic's small-business plugin gives vendor statements one job, which is finding gaps in the books. They are not used for creating entries. Claude is told to proceed as follows.

1. **Compare open items with the ledger.** Set the statement's open items against what the books already hold.
2. **Follow up on items that only the statement shows.** The skill reads these as bills the owner never received. The next move is to ask the vendor for a copy.
3. **Check items that only the books show.** These have often been paid and applied already, so confirm before chasing anyone.
4. **Look for the usual cause when amounts differ.** A credit memo or a partial payment usually explains the disagreement.
5. **Do not enter a statement line as a bill.** The rule is "Never create a bill from a statement line." Such a line lacks invoice detail, line items and a tax breakdown, and entering it leaves an entry that nobody can audit later.

Statements also figure in the skill's example of a duplicate, where the same invoice number appears once as an emailed PDF and again on a monthly statement: "Same invoice number. One of them is a copy."

Two other example wordings deal with information that is missing. When a receiving ticket has no matching bill, the goods were received but never billed, and the skill treats that as worth knowing before the month closes. When glare makes the total on a photographed invoice unreadable, the bill cannot be staged until the total is supplied.